**Top-level fields of a Get Cost Report response**

`GET /v1/organizations/cost_report`, the Claude API's legacy Get Cost Report endpoint, answers a successful request with HTTP 200 and a JSON object of three top-level fields. `data` is an array of time buckets, oldest first. `has_more` is a boolean that indicates whether more results exist. `next_page` is the pagination cursor for the following page, or `null` when `has_more` is false. The endpoint is part of the legacy Usage and Cost API, and new integrations should use `GET /v1/organizations/analytics/cost` in the Usage and Cost Analytics API.